**Currency on the Tax Qualified Invoice (TQI)**

The Tax Qualified Invoice (TQI) that Anthropic issues to a Japanese customer shows the amount of Japanese consumption tax (JCT) in Japanese Yen (JPY). JCT is the 10% tax that Anthropic adds to all plan prices starting April 1, 2026. The yen display concerns the JCT amount, while the customer's billing currency remains unchanged.